Narrowing down funds or ETFs by Morningstar category, ratings, fees, assets, returns or risk is a screening task. A user who wants Claude to filter ETFs by their fees, for example, is making this kind of request. The Morningstar plugin, listed in the Claude plugin marketplace on claude.com, assigns such screening to its fund-screener skill.